# Questions and answers: what happens after applying to the External Researcher Access Program

Anthropic's External Researcher Access Program offers free API credits to AI safety and alignment researchers. These answers cover the period after the form has been sent.

**How much does an approved applicant get?**
The account receives $1000 in API credits. Larger amounts are possible only in rare special cases.

**Will Anthropic say why an application was turned down?**
No. It reserves the right to reject a submission for any reason and cannot give each applicant an explanation. Unapproved submissions receive no individual response, a consequence of volume: a single week can bring thousands of applications. Anthropic does carefully review all entries.

**Our research program holds its credits in one Claude Console organization. What can we do with that setup?**
The program can bring collaborators in or remove them as needed, watch usage across the team, and make sure the group complies with Anthropic's policies.

**Our needs have changed a great deal since approval. What is the right step?**
Submit an updated application. That is the channel for discussing whether the allocation should be adjusted.

**When is email appropriate?**
Write to researcheraccess@anthropic.com when a problem needs an urgent answer. Suddenly running out of credits ahead of a major conference is an example. A question that the program's FAQ already addresses will go unanswered, so check the FAQ before sending a message.